**Troubleshooting: an older reference to Anthropic's Privacy Policy doesn't match what you see**

Titles and section numbers in Anthropic's privacy documents have changed over time, so notes written earlier may point to a name or number that has since changed.

**Symptom: you are looking for the "Notice on Model Training".**
Cause: the document was renamed. In the Privacy Policy changes announced for September 28, 2025 (effective date later moved to October 8, 2025), Anthropic updated the notice and retitled it the "Non-User Privacy Policy".
Fix: look for the new title, and expect differences in the text, since the notice was updated as well as renamed.

**Symptom: your notes cite Section 12 for residents of Brazil.**
Cause: that number dates from an earlier version. Effective December 17, 2024, Anthropic expanded what was then Section 12 (Supplemental Disclosures for Residents of Brazil) to reflect its use of Standard Contractual Clauses (SCCs) for international data transfers outside of Brazil. Later, effective January 12, 2026, Anthropic consolidated its regional supplemental disclosures under Section 11.
Fix: check Section 11 for regional supplemental disclosures.

**Symptom: you want the earlier wording, not the current text.**
Fix: open the Privacy Policy page and use the Previous Version link at the top, which shows the previous version of the policy.

**Symptom: you can't tell when something changed.**
Fix: read "Updates to our Privacy Policy" in the Anthropic Privacy Center. Anthropic keeps a running summary of changes in that article, grouped by effective date, so a renamed document or a consolidation can be matched to its date.